A senior attorney asks a trainee to draft a reusable notice telling employees to keep certain records and to confirm that they have read it. The trainee is unsure what the notice must contain. This is a litigation hold, or discovery hold, and the `/legal-response` skill in Anthropic's Legal Productivity Plugin lists six key elements for its template.

It needs the matter name and reference number, along with clear preservation obligations. It states the scope of preservation: date range, data types, systems and communication types. It includes a prohibition on spoliation, and the skill's example notice contains this line:

```
DO NOT delete, destroy, modify, or discard any potentially relevant materials.
```

The final two elements are a contact for questions and an acknowledgment requirement. The skill assists with legal workflows but gives no legal advice, so qualified legal professionals should review the notice before it is sent.